**Linking your own Blackbaud ID to Claude**

Reaching Raiser's Edge NXT data from Claude as an individual user involves two sign-ins: an enterprise account for Claude and a Blackbaud ID. After logging in to Claude, the user finds Blackbaud by searching the connectors directory, opens its page and connects it, then signs in with the Blackbaud ID and grants permissions. A status of "Connected" indicates that setup of the Blackbaud connector has finished.